Task budgets, the Claude Platform beta feature (header `task-budgets-2026-03-13`) that gives Claude an advisory token allowance for an agentic loop, are supported on these models: claude-fable-5-2, claude-mythos-5-2, claude-fable-5-1, claude-mythos-5-1, claude-fable-5, claude-mythos-5, claude-mythos-preview, claude-opus-5-6, claude-opus-5-5, claude-opus-5, claude-sonnet-5-6, claude-sonnet-5-5, claude-haiku-5-5, claude-opus-4-8 and claude-opus-4-7. A developer who wants the model to pace a long tool-using job against a token countdown picks one of these fifteen model IDs.